**Two chats sharing one session key**

If a backend stores two separate chats under the same key, thinking generated in one can be sent as part of the other. Claude Opus 5.5 and other models with preserved thinking sign each thinking block to the conversation that produced it, so the misplaced block fails the Claude API's check. The remedy is to repair how sessions are keyed, since no earlier turn was actually edited. The failure is labeled `kind=unrelated` / `pattern=foreign_prefix`.